# A Colleague's Objections to a Latency Test Plan for a Claude API Agent

*A developer showed average response times for three changes to an agent on the Claude API. A colleague asked what the averages left out.*

**"We prefetch now. The typical wait dropped, so aren't we done?"**
Not yet. Prefetching runs predictable tool calls before the first model call and supplies their results in the first user turn. Time the slow tail as well as the typical case. Claude's first call may then think before emitting anything, so if a person is waiting on the screen, check the time to first visible output.

**"Our subagents are quicker on a different model. Is that allowed?"**
Yes. A subagent, which is a separate request handling one subtask, can use a different model and effort level from the main agent, and both should suit the subtask. The subagent's own speed is the wrong yardstick, though. Compare seconds, quality and cost for the entire task.

**"Compaction is on. Why does one turn in each long session stall?"**
Compaction has the model write a summary on the server in place of older turns, and producing that summary is itself a generation. When it fires at a token threshold, the request that crosses the line writes the summary first. Where an on-demand form is offered, request the summary separately in the background while room remains, and no turn waits.

**"If timing is fine after that, can we ship?"**
Run the eval, the scored test set, for recall first. After compaction the model works from the summary instead of the turns it replaced.